**From an engineer writing error handling:** Which HTTP status codes should my client expect when Claude Managed Agents refuses something budget-related? I was going to branch on several.

**Answer:** One status covers them all. Session budgets (hard spend caps on a session, in beta) reject requests with a 400 in five cases:

1. An event that starts work, such as `user.message`, arrives while the session is at or over its budget.
2. The cap is set at or below the session's consumed list cost, meaning its spend priced at public list rates.
3. A budget is added to a session created without one, or re-added after removal.
4. `amount` isn't a positive whole number of cents, or `currency` isn't `USD`.
5. A budgeted create references a model with no public list price.

The status code alone won't tell these cases apart.